# Claude Code Defaults That Moved: Before and After

Three behaviors of Claude Code changed in one release and were revised again a few versions later. A fourth change redirected where plugin authors should put two declarations.

| Behavior | Earlier state | Later state | Alternative |
|---|---|---|---|
| Base for `EnterWorktree` branches | Local `HEAD`, from 2.1.128 | `origin/<default>`, from 2.1.133 | `worktree.baseRef: "head"` |
| Gateway `/v1/models` discovery | Automatic in 2.1.126–2.1.128 | Opt-in, from 2.1.129 | `CLAUDE_CODE_ENABLE_GATEWAY_MODEL_DISCOVERY=1` |
| Ctrl+R history picker | All projects before 2.1.124 | All projects again, from 2.1.129 | Ctrl+S narrows the search |

The worktree row is the one that affects commits. Version 2.1.133 added `worktree.baseRef`, with the values `fresh` and `head`, and it governs `--worktree`, `EnterWorktree` and agent-isolation worktrees. Its default, `fresh`, branches from `origin/<default>`. Anyone who wants unpushed commits to be present in new worktrees needs to choose `head`, which branches from local `HEAD`.

The gateway row concerns the `/model` picker, which on 2.1.129 discovers a gateway's models only after the variable is set to `1`.

The history row restores older behavior. In 2.1.129, Ctrl+R defaults to searching all prompts across all projects, as it did before 2.1.124, and pressing Ctrl+S limits results to the current project or session.

Plugin manifests changed more gently in 2.1.129. The `themes` and `monitors` declarations should now sit under `"experimental": { ... }`. Top-level placement continues to function, and the consequence of keeping it is a warning from `claude plugin validate`.